**Where orchestration runs when tools run in a customer's environment**

Orchestration, context management and error recovery are the jobs of the agent loop in Claude Managed Agents, and that loop remains on Anthropic's infrastructure even when a customer hosts the place where tools run. Only the execution of tools shifts into the customer's own configured environment. This split is how self-hosted sandboxes work, a feature Anthropic released in public beta on May 19, 2026.